A product counsel whose team wrote its standard letters for one country receives an inquiry from someone living in another. He wonders what in the letter has to change besides the name. The `/legal-response` skill in Anthropic's Legal Productivity Plugin gives Claude four jurisdiction-specific adjustments to make while generating a response.

Claude is to verify that the cited regulations are correct for the requester's jurisdiction, adjust timelines to match applicable law, include jurisdiction-specific rights information, and use jurisdiction-appropriate legal terminology. The plugin's default playbook examples reflect U.S. legal positions (Delaware, New York, California), and teams under other legal systems must customize `.claude/legal.local.md` before relying on the plugin's analysis. If multiple jurisdictions are involved with conflicting requirements, the skill escalates and does not produce a templated reply. Qualified legal professionals should review the result, which is not legal advice.